`mirrorVideo` is a method on the media stream of the Zoom Video SDK for Web, the object that `client.getMediaStream()` returns. It takes a boolean and is awaited: `true` turns mirroring on and `false` turns it off. The Zoom plugin's video-sdk reference notes that the toggle is useful for self-view.

```javascript
const stream = client.getMediaStream();

await stream.mirrorVideo(true);   // Enable mirror
await stream.mirrorVideo(false);  // Disable mirror
```